`kubectl apply -f rendered.yaml` deploys a Claude Enterprise MCP tunnel stack from the manifests that `helm template` rendered, and Kustomize can apply the same file. Check the rollout afterward:

```bash
kubectl apply -f rendered.yaml
kubectl -n mcp-tunnel rollout status deployment/mcp-tunnel
```

Both methods require the **Your own server certificate** option, in which you create a dedicated certificate authority and you issue and renew the proxy's certificate. They don't work with **Setup token** or **Your own CA**.